**What comes back after a successful Google project data controls update**

After a POST to `/v1/organizations/providers/google/projects/{project_number}/data_controls` succeeds, the Claude API answers with status 200 and an object describing the project's settings. In Anthropic's example, the customer-managed encryption key control appears under `cmek`, the customer-owned storage control under `storage`, the Google Cloud project under `project_number`, and a timestamp under `updated_at`. A fifth top-level field, `type`, labels this result of the beta Update Google-Managed Project Data Controls endpoint:

```json
"type": "google_managed_project_data_controls"
```